**`jobs.cancel` and `jobs.delete` in BigQuery**

`jobs.cancel` and `jobs.delete` are two BigQuery REST API methods that act on a single job, and each takes a `location` parameter. The bigquery-api skill in claude-tag-plugins describes `jobs.cancel` as best-effort. It describes `jobs.delete` as removing the metadata for a finished job. The two use different HTTP verbs, and `{p}` in the paths stands for the project.

```
POST   /projects/{p}/jobs/{jobId}/cancel   # jobs.cancel
DELETE /projects/{p}/jobs/{jobId}/delete   # jobs.delete
```